**I've got a Polywhaler login already. Any account works for hooking it up to Claude, right?**

No, the plan matters. The Polywhaler plugin for Claude, which looks up large prediction market trades on Polymarket and Kalshi, requires a Polywhaler account on the Quant plan. Check which plan your login is on before you connect.

Usage is metered as well. Each tool call counts as one request against the account's daily API quota. The count is per tool call, not per question you type, so if Claude calls `get_wallet` and then `get_wallet_positions` while answering a single question, those two calls use two requests from that day's quota.